While tidying an older laptop at a design studio, the office's IT generalist, Solveig, found a hidden credentials file repeated in folder after folder of the Claude app's sessions. She started writing a cleanup script to remove them across the studio's machines.

Those files come from in-app Google sign-in in Claude Desktop on 3P with Google Cloud's Agent Platform (formerly Vertex AI). Before Claude Desktop 5.1231.0, the app wrote the user's Google refresh token, the credential it exchanges for short-lived access tokens, to a `.gcp-credentials.json` file in each session's folder. From version 5.1231.0 on, the app deletes those files at launch and keeps the refresh token in the app.

Solveig can update the machines to 5.1231.0 or later and have the app launched, which removes the `.gcp-credentials.json` files that her script was meant to find.